When Anthropic has verified the identity of the developer behind a plugin, the Claude marketplace shows that plugin with the Verified developer tier. The tier is a statement about who made the plugin. One plugin with this label is the Microsoft Ads (Bing Ads) plugin from Markifact, listed as Microsoft Ads by Markifact.